A logistics company uses Claude Platform on AWS for its route-planning assistant and has workspaces in two AWS Regions. Its infrastructure developer wants to configure trace export from code and wonders where the requests go and who is allowed to send them.

The object to manage is a telemetry destination, which tells the API the OTLP endpoint that receives OpenTelemetry spans and how to authenticate with it. On Claude Platform on AWS, Admin API requests for destinations are signed with AWS credentials and sent to this address:

```
https://aws-external-anthropic.{region}.api.aws
```

Permission comes from AWS: the IAM policy determines who can manage destinations.

The Region matters when the request names workspaces. An Admin API request on Claude Platform on AWS can include only the workspaces of the caller's AWS account in the Region that the request goes to, so the developer cannot list workspaces from both Regions in one request.